After setting up an AWS role so that Claude could help his analytics team from Slack, Devon found `InvalidIdentityToken` on the `AssumeRoleWithWebIdentity` event in CloudTrail. He had entered only Anthropic's host name as the identity provider URL.

For a role connected through Claude Tag's federated agent access, this code points at the IAM OIDC identity provider, the AWS record of the issuer that signs Claude's tokens. Two settings need confirming. First, the provider's URL must be exactly the following, with the `/agents` path:

```
https://identity.anthropic.com/agents
```

AWS displays that value without `https://`, so a missing scheme on screen isn't the problem, while Devon's missing path is. Second, the provider's audience list must include `sts.amazonaws.com`.